`allow_mcp_servers` has four other spellings across the SDKs: `allowMcpServers` in Java, `allowMCPServers` in PHP, `AllowMcpServers` in C# and `AllowMCPServers` in Go. In a Claude Managed Agents (beta) cloud environment with `limited` networking, `true` permits outbound access to the MCP server endpoints configured on the agent, on top of whatever `allowed_hosts` contains. The alternative is to add each server's host to `allowed_hosts`. A Python SDK example of the flag:

```python
environment = client.beta.environments.create(
    name="mcp-agent",
    config={
        "type": "cloud",
        "networking": {"type": "limited", "allow_mcp_servers": True},
    },
)
```